# Worked example: submitting a notebook to anthropics/claude-cookbooks

Suppose a developer has written a text-to-SQL notebook for the Claude Cookbooks and is ready to open a pull request in the anthropics/claude-cookbooks repository. The repository's contributing guide shapes each part of the submission.

She starts with the title. Pull request titles use conventional commit format, the same `<type>(<scope>): <subject>` pattern required of commits. Her change is a new feature, so the type is `feat`:

```
feat(skills): add text-to-sql notebook
```

Next comes the description, which the guide says should include four things. She writes a short entry for each:

- **What changed:** a text-to-SQL notebook was added.
- **Why:** her reason for adding it.
- **How to test:** the steps a reviewer can follow to try it.
- **Related issues:** the numbers of any issues that the change relates to.

She then pushes the branch and creates the pull request:

```bash
git push -u origin your-branch-name
gh pr create  # Or use GitHub web interface
```

The repository's GitHub Actions workflows do their work automatically. They validate notebook structure, lint code with ruff (a Python linter and formatter), and check links, and Claude reviews the code and the model usage. The workflows also test notebook execution, which is for maintainers.

Her submission carries a licensing consequence as well. The project is under the MIT License, and by contributing she agrees that her notebook will be licensed under that same license.